A real-estate listing tool has a "Tidy agent notes" button. The developer expected the request behind it to return the cleaned notes, yet the reply came back with nothing to display.

That is normal for Dreams, the research-preview feature of Claude Managed Agents that reorganizes a memory store. A dream is an asynchronous job, so creating one returns a `dream` resource that has only been queued. An excerpt of that response:

```json
{
  "type": "dream",
  "id": "drm_01AbCDefGhIjKlMnOpQrStUv",
  "status": "pending",
  "outputs": [],
  "session_id": null,
  "ended_at": null,
  "archived_at": null,
  "error": null
}
```

The ID starts with `drm_`, `outputs` is empty, and the other four fields shown are null. The button should save the ID and poll it, in the Python SDK with `client.beta.dreams.retrieve(dream.id)`, because dreams typically take minutes to a few hours.